**Can the orchestrator in Valuation Reviewer update records in our portfolio system? I figured it could, since it's the tier with the connector.**

It can't. In the Valuation Reviewer managed-agent template from anthropics/financial-services, the `valuation-runner` / Orchestrator tier does hold the portfolio connector, but that connector is read-only. The tier's tools are `Read`, `Grep`, `Glob` and `Agent`, with no `Write` or `Edit`. It also does not touch untrusted documents: the GP-provided valuation packages are handled by a separate tier, `package-reader`. The other two tiers, `package-reader` and `publisher`, have no connectors at all.